**Team style guide entry: defining tools that code execution may call (Go)**

This convention applies to custom tools sent to the Claude API with the Anthropic Go SDK when they use programmatic tool calling, meaning that the tool names code execution as a permitted caller.

**Use the standard types.** Write such tools as `anthropic.ToolParam`. Programmatic tool calling and input examples (sample inputs attached to a tool definition) are both outside beta in the Go SDK. `AllowedCallers` is a `[]string`, `InputExamples` is a `[]map[string]any`, and neither takes a beta namespace or a beta header.

**List the code execution tool next to the custom tool.** A tool with `AllowedCallers` is declared beside `CodeExecutionTool20260120Param`, set through the `OfCodeExecutionTool20260120` variant. Its caller string is `"code_execution_20260120"`.

**Keep both features on one definition.** A single `ToolParam` can carry callers and examples at once, so do not split them across two tools:

```go
Tools: []anthropic.ToolUnionParam{
    {OfCodeExecutionTool20260120: &anthropic.CodeExecutionTool20260120Param{}},
    {OfTool: &anthropic.ToolParam{
        Name:        "lookup_order",
        Description: anthropic.String("Look up an order by id. Returns it as JSON."),
        InputSchema: anthropic.ToolInputSchemaParam{
            Properties: map[string]any{"order_id": map[string]any{"type": "string"}},
            Required:   []string{"order_id"},
        },
        AllowedCallers: []string{"code_execution_20260120"},
        InputExamples:  []map[string]any{{"order_id": "A-1001"}},
    }},
},
```

**Write one map per example.** Every element of `InputExamples` is a `map[string]any` that holds one sample input. Above, the schema defines `order_id` as a string, and the example supplies `"A-1001"` for it. A second sample would be a second map in the slice, such as `{"order_id": "A-1002"}`. Reviewers should compare example keys with the schema's properties whenever either one changes.